A change review on a live Linked billing app (Claude Platform OAuth, beta) doesn't hold the change back. The edit applies the moment the Claude Console saves it, which means customers see the new version while Anthropic is still reviewing. The app's status is **In review** throughout. When Anthropic finishes, it usually sends the result by email to the person who saved the change.